An outage earns the customer only a small credit, and that credit will not cover what the downtime costs the business. This is the message a stakeholder should take from a contract review finding that reads "SLA credits capped at 10% of monthly fee." The plain-English rendering is one of the legal-to-business translations listed in `stakeholder-summary`, the skill in the commercial-legal plugin of Anthropic's claude-for-legal repository that condenses a completed contract review for people outside legal.